A touring theater company labels Claude projects by production, choosing from a fixed set of titles. Setting the new autumn play on a project failed. The developer then tried to add the title to the set, and that failed too, with a different code.

Both are `400` errors from project tags, a beta Admin API feature, and both concern a tag key that takes only values on its list. The first, `tag_value_not_on_list`, means that the value isn't active on the list. A value that was never there has to be added, and an archived one has to be restored by an owner. The second, `too_many_listed_tag_values`, means that the list is at its limit on active values. An owner can archive values in claude.ai, such as the titles of finished productions. After that, the developer adds the new title and sets it on the project.